A pair-programming assistant holds long conversations with a cached prompt. Most turns are small edits, but now and then the user asks for a hard debugging pass. The developer wants Claude to work harder on those turns without losing the cache, and has considered opening a separate conversation for them.

Per-message effort fits this case. Effort is the Claude Platform parameter that controls how many tokens Claude spends, normally set once on a Messages API request as `output_config.effort`. Claude Fable 5.2, Claude Mythos 5.2 and Claude Opus 5.6 can also change level partway through a conversation by means of a per-message `output_config`, and doing so keeps the prompt cache intact.

With it, the assistant can raise the level for the debugging turn and lower it afterward in the same conversation. The capability is limited to supported platforms, so the developer should confirm that his is one of them.